**Q: I'm filling in the URL for the Claude API's List Compliance Role Permissions endpoint. Both IDs in the path are plain UUIDs, right?**

Only one of them is. The path `/v1/compliance/organizations/{org_uuid}/roles/{role_id}/permissions` has two parameters, both strings, and they use different formats:

- `org_uuid` is the organization UUID.
- `role_id` is the role's tagged ID, meaning an ID with a prefix, such as `rbac_role_abc123`.

A request for the permissions of that example role therefore looks like this:

```
GET /v1/compliance/organizations/$ORG_UUID/roles/rbac_role_abc123/permissions
```

Replace `$ORG_UUID` with your organization's UUID and `rbac_role_abc123` with the tagged ID of the role you want to inspect.